**Q: I've integrated plenty of APIs, and my habit is to treat "request sent" as "connection works." For the Claude API, am I done once the test call goes out?**

Not quite. Checking connectivity to the Claude API has a final step after the test request: verifying that the request was successful. That verification can include examining three things, namely the response status code, the response body, and any error messages. So instead of stopping when the call leaves your code, inspect what comes back. The full sequence is to create an API key in your Claude Console account, make a test request to the API with that key, and then confirm its success.